**Self-test: Claude Models on Google Cloud (Google managed)**

Try each question before reading its answer.

**1. A dashboard reads spend from the Usage and Cost API. Will it work with this offering?**
No. That API is unavailable, as are the Message Batches API, Models API, Admin API, and Compliance API. Your invoice comes from Google Cloud, and prices appear on Google Cloud's Generative AI pricing page. They also vary with the endpoint type you call.

**2. A request points to an image by URL. Is that allowed?**
No. URL sources for images and documents aren't supported, and neither is the Files API.

**3. A prompt with dozens of photos is far below the token limit. Can its size still be a problem?**
Yes. Agent Platform limits request payloads to 30 MB, and many images or large documents may reach that cap first.

**4. Which agent features are ruled out?**
Claude Managed Agents, Agent Skills, the MCP connector, and programmatic tool calling. The server-side tools code execution, web fetch, and advisor are unsupported as well.

**5. Who handles a request for more quota?**
Google Cloud manages rate limits and quotas for this offering and documents how to ask for an increase. It also governs data handling.

**6. Put these steps for migrating from Claude Models on Google Cloud (Anthropic managed) in order: test, swap the client, install the package, check IDs and features, set up access.**
First set up access for the project and the identity making calls. Next install the SDK package that provides the Google-managed client, then replace the import and client, then check model IDs and features. Last, run a test request followed by your own code. Read about the rate limits before moving production traffic.